`hook-linter.sh`, a script in the plugin-dev toolkit's hook-development skill, applies ten checks to Claude Code hook scripts. It looks at shebang presence, `set -euo pipefail` usage, stdin input reading, proper error handling and variable quoting, the last of which is for injection prevention. The other five checks cover exit code usage, hardcoded paths, long-running code detection, error output to stderr and input validation.

```bash
./hook-linter.sh <hook-script.sh> [hook-script2.sh ...]
```